Suppose a company builds on the Claude API in a Claude Console organization and also has employees using claude.ai through a Claude Enterprise organization. Its finance team wants token usage and cost figures for each organization, pulled by code. One API can report those two measures for either kind of Claude organization, and its name is the Usage and Cost Analytics API.